**How `localhost:8080` reaches the proxy from another container**

In the compose file for Claude Platform MCP tunnels (research preview), one container points at `http://localhost:8080` even though the proxy is a separate service. This works because the two share a network namespace. The container in question is `cloudflared`, which runs `tunnel --no-autoupdate run --url http://localhost:8080` and reads `TUNNEL_TOKEN` from its environment. The line that joins it to the proxy's namespace is:

```yaml
    # Share the proxy's netns so localhost:8080 reaches it.
    network_mode: "service:mcp-proxy"
```